`bearerTokenProvider` in TypeScript is the option that lets you supply access tokens yourself to the SDK client for Claude Models on Google Cloud (Anthropic managed). It is `token_provider` in Python, `tokenProvider` in PHP, `.bearerTokenSupplier()` in Java, `GoogleCloudClientOptions.TokenProvider` in C#, and `Auth::token_provider()` in Rust. You pass a function or token source at client creation. In these SDKs the client asks it for a token on every request, which leaves caching and refreshing to you. The Go client is different and caches the token until it expires.